**Q: In one conversation, users of my Claude assistant ask for quick lookups and then the occasional tough analysis. Must one effort level serve both?**

No. If testing effort levels gives a mixed result, where only some tasks improve with more thinking and tool-call depth, run routine user turns at the lower setting and raise effort only for the turns that need it.

Use the Claude API's per-message form of effort, which keeps the cached prefix. Changing top-level effort mid-session invalidates the cache. The per-message form is not accepted everywhere, so check where it is supported.

Something must identify the hard turns: the task type, if your application knows it, or a classifier, whose cost and mistakes count against the saving. Validate the result on your eval.